**Got an empty page back while searching Claude API user profiles for open bans. Safe to report "none found"?**

Not until you have looked at `next_page`. When you list user profiles with `enforcement_status[]=restricted` and `enforcement_status[]=banned` to find open enforcement actions (restrictions and bans), a response might hold fewer profiles than `limit`, or none, while the list still continues.

The end is marked by one condition: `next_page` is `null`. If it has any other value, request another page. Stopping at a short or empty page can make you overlook restricted or banned profiles further along.

The filter also needs a request without `user-profiles-2026-09-04` or an earlier user profiles beta in `anthropic-beta`, since those make it return a `400`.